The MCP connector on Anthropic's Messages API gained a beta change that was announced in the Claude changelog on December 18, 2026. MCP stands for Model Context Protocol. When a tool on a remote MCP server returns an image in its result, the connector passes that actual image to Claude. The changelog entry is titled "Claude can now see images returned through the MCP connector," and its diagram shows a chart image from a remote MCP server passing through the connector to Claude.